`mcpFileMentionsEnabled` lets members of a Claude Desktop on 3P (third-party) deployment type @ in a chat to find files from their own Google Drive and Box, but setting it to `true` is not always enough. Nothing is listed in three situations: while `mcpPersistentAlwaysAllowEnabled` is `false`, where `toolPolicy` blocks or asks for the search tool, and in Admin Console organizations under HIPAA.